**Sending Claude Code's OpenTelemetry data to an organization's collector**

An organization that manages Claude Code in the terminal through the Enterprise Admin Console can receive OpenTelemetry data at its own collector. The route runs straight from each developer's computer to the collector, and Anthropic is not an intermediate stop. Claude Code sends data this way once an admin has entered a value in the console field named **OTLP endpoint**.